The **Seat tiers** and **Products** steps of the Claude for Government tenant setup wizard are conditional. They show up only when the tenant has one active organization. **Seat tiers** deals with each person's spend limits, and the optional **Products** step controls which Claude products members can sign in to. When a tenant has more than one active organization, the tenant wizard leaves both steps out, and each organization's owner handles them in the organization setup wizard.